**We run Claude Managed Agents on our own server. Do I manage risk detection from some hosted dashboard, or is there something local?**

Use the local one. A self-hosted Claude Managed Agents server has its own console, and you set up sign-in for that console yourself. Anthropic's page "Use the console on your server", at https://platform.claude.com/docs/en/managed-agents/self-hosted/console, covers setting up sign-in and explains who sees what.

The console matters for risk detection, the feature in which Claude reviews your agents' sessions every day and flags risky behavior. To start a check immediately instead of waiting for the daily one, click **Run check** in the console on your server. Not every server can run risk detection, so check its availability for yours.